Keeping several Claude Code plugins side by side in one parent folder lets you load them from one place instead of naming each. Claude Code recognizes such a parent by what is absent from it: there is no `.claude-plugin/` directory, and its top level contains no plugin components. With Claude Code v2.1.265 or later, pass that parent to the flag that loads plugins for a session, as in `--plugin-dir ./plugins`.